For Anthropic to renew an MCP server's OAuth token in Claude Managed Agents (beta), it needs four things from you: `refresh_token`, your OAuth `client_id`, `token_endpoint` (where it will post the `refresh_token` grant) and `token_endpoint_auth`. Getting the first access and refresh tokens remains your task, and the method depends on what the MCP server documents. The four values together form the `refresh` block, placed under `auth` in the vault's `mcp_oauth` credential.